Dmitri administers the laptops for a university research lab. A student who is about to build a Python MCP server asks for a machine that can run the browser-based testing tool, and Dmitri's standard image has Python plus an old Node.js install that nobody has touched in years.

Python alone is not enough here. The testing tool is the MCP Inspector, which comes with the Python MCP SDK and is started like this:

```bash
mcp dev mcp_server.py
```

The `mcp dev` command now starts version 2 of the inspector, and version 2 needs Node.js 22.19 or later. Dmitri should check which Node.js version the laptop has and upgrade it if it is older than 22.19. Once that is in place, the student activates the project's Python environment, runs the command and opens the local URL that it gives.